**Setting one workspace on a federation rule may still leave several enabled**

Naming one workspace doesn't guarantee that a federation rule ends up in that workspace alone. When an all-workspaces rule is restricted through the Anthropic Terraform provider, it is enabled in each workspace on its `workspace_ids` list and nowhere else, and that list may be longer than the single ID you supplied. The restriction itself pairs the rule's `workspace_id` with `applies_to_all_workspaces = false`, both in the same apply.

```hcl
workspace_id              = "wrkspc_00000000000000000000000"
applies_to_all_workspaces = false
```